The clinical-trial-forecast report style guide, part of an Anthropic skill for forecasting trial success, sets hard limits on sentences. None may exceed 30 words, and each section's mean sentence must stay under 22 words. A semicolon may join two clauses but never three. A parenthetical aside stops at eight words. Any list of more than three items, such as countries, dates or trials, becomes a sub-bullet list or a table. These limits outrank the guide's softer targets, which prefer 12–22 words per sentence and 18–30 words per evidence sentence.